**How does the built-in GitHub connector in Claude Desktop on 3P choose its proxy? We're on GitHub Enterprise Server.**

It uses the app proxy (`egressProxyUrl` or `egressProxyPacUrl` if set in managed configuration, otherwise the OS proxy settings), resolved for the host that serves the GitHub API. For GitHub Enterprise Server, that is your instance's own host. Other setups resolve against `api.github.com`, or `api.<tenant>.ghe.com` for a tenant on `ghe.com`. The lookup happens when the app starts the connector's server, such as at launch or after a sign-in. Watch for SOCKS: if the answer for that host names only SOCKS proxies, the connector's server connects directly to GitHub.